**Four people to ask before enabling Enterprise Frontier Safeguards**

An Organization Admin turns on Enterprise Frontier Safeguards (EFS) for a Claude Platform workspace, but other teams feel the effects. For a company offering EFS to customers, four short conversations cover these effects.

**The owner of agent and batch jobs.** Ask what runs in the workspace. With EFS on, it refuses some features. New Claude Managed Agents sessions won't start, and sessions that already exist accept no further messages. If the organization has Legacy Zero Data Retention (ZDR), new batches are refused too.

**Whoever manages Claude Code in this organization.** Ask whether it shares Claude Code data through the Development Partner Program. EFS turns off Anthropic Human Review, an Anthropic team's review of what safety monitoring finds, and turning that off ends the sharing. The scope is the full organization, even when only one workspace gets EFS.

**The person who knows what customers send.** Ask whether any traffic includes protected health information (PHI). None may reach an EFS workspace, including PHI sent on behalf of customers. EFS is outside the Business Associate Agreement (BAA) and isn't a HIPAA-eligible service.

**The current owner of the workspace, if it already exists.** Ask whether it carries traffic. Reuse doesn't follow the creation steps. It has its own procedure, Existing workspaces and Legacy ZDR. On a workspace with traffic, some requests can stay beyond the reach of Access Transparency, the record of Anthropic personnel accessing covered data, for as long as those requests are kept.